A Skill's `description` has two jobs in Agent Skills, and doing only one falls short of the requirement. It states what the Skill does, and it states when Claude should use the Skill. Here the first sentence handles the "what" and the second handles the "when":

```yaml
description: Extract text and tables from PDF files, fill forms, merge documents. Use when working with PDF files or when the user mentions PDFs, forms, or document extraction.
```

The field belongs in the YAML frontmatter of the Skill's `SKILL.md` file.